# How to check retention and location before using Claude Opus 5.6 on Claude Platform on AWS

Claude Opus 5.6 is a Covered Model. Covered Models require 30-day data retention unless an organization qualifies to use them under Zero Data Retention (ZDR). These steps establish which data rules apply to a workspace on Claude Platform on AWS.

1. **Start from the default.** The retention policy is the same one that the first-party Claude API uses. ZDR is available on request, and the Anthropic account representative enables it for the organization.
2. **If ZDR is in place, ask about the model.** A ZDR arrangement might not apply to every model. The account representative can say whether the organization qualifies to use Covered Models such as Claude Opus 5.6 under it.
3. **Handle a negative answer.** An organization that does not qualify has two paths. It can keep workloads that need ZDR on a model that has no 30-day retention requirement, or it can turn to one of the other ways to use a Covered Model.
4. **Look up when the workspace was created.** Anthropic uses AWS infrastructure to process API requests, run inference, and store workspace content such as prompts, outputs, files, Skills, and batches. For a workspace created before September 18, 2026, 00:00 UTC, Anthropic might do all three outside AWS. Whatever the creation date, subservices might change without notice.
5. **Pin the geography where that is wanted.** The `inference_geo` parameter pins inference to a specific geography. It is set for each request, so every call that should be pinned carries it.